**`coworkTabEnabled` in Claude Desktop on 3P**

`coworkTabEnabled` is a boolean managed-configuration key for Claude Desktop on 3P, the third-party deployment of the Claude desktop app. The app labels it "Allow tasks". It lets Claude work on longer tasks such as research, analysis and documents. The default is `true`, and the key has existed since version 1.9659.0. It is now deprecated and accepted only until December 17, 2026, so administrators should use `desktopHome` in its place.